The Convex connector for Claude is limited to giving guidance. Its four tools, `start_convex_app`, `add_convex_to_existing_project`, `get_convex_scaling_guidance` and `get_runbook`, return instructions and reference material. According to its marketplace listing, "They do not execute commands, modify projects, inspect customer databases, or deploy applications." A scaffold command from `start_convex_app`, for example, is returned as text and is not run by the tool.